**Q: My understanding is that `hubspot-crm-api-readiness` in HubSpot Skills - Automations.app plans bulk updates to CRM records through the API. Right?**

No. The `hubspot-crm-api-readiness` skill, part of the HubSpot Skills - Automations.app plugin in the Claude marketplace, plans read-only data pulls from the HubSpot CRM API. Its subject is getting data out of HubSpot, and its described job is the planning of those pulls. Alongside the pulls themselves, it plans four things: object associations, property selection, pagination, and limits. A developer preparing to read CRM data from HubSpot would use it to work out which properties to select and how to handle pagination and limits.